**Where 17 Claude models choose their own thinking depth on Google Cloud**

A developer who wants Claude to decide its own reasoning depth per request, with no token budget, can pick from 17 models on the Google managed offering of Google Cloud. Six are Opus versions (4.6, 4.7, 4.8, 5, 5.5, 5.6) and four are Sonnet versions (4.6, 5, 5.5, 5.6). Claude Fable and Claude Mythos each contribute versions 5, 5.1 and 5.2, and Claude Haiku 5.5 completes the set. The feature is adaptive thinking, reached through the Messages API on Claude Models on Google Cloud (Google managed).